**Allowed domains**

Allowed domains are the email domains permitted to join a Claude Team or Enterprise organization, and they are kept in Organization settings. They matter when some staff have email addresses on a domain other than the organization's usual one. Before those staff members can be added to the Claude organization, their domain has to be added to the allowed domains.